# Questions and Answers on the Zoom Plugin's macOS Video SDK Skill

**Where is the skill, and what kind of project does it fit?**

The skill named `zoom-video-sdk-macos` is part of the Zoom plugin for Claude, a partner-built plugin in the knowledge-work-plugins repository that Anthropic publishes on GitHub. It fits a native macOS desktop app built on the Zoom Video SDK, where the goal is a custom video session. Its description names native UI control, tokenized join, and desktop-oriented media/device workflows as features of such a project.

**Is it marked for direct invocation by a user?**

It is not. The metadata at the top of the skill's `SKILL.md` file contains the line `user-invocable: false`.

**Which trigger phrases does it list?**

There are five entries under `triggers` in the same metadata: "video sdk macos", "zoom video mac", "macos custom video", "mac desktop video sdk" and "video sdk cocoa".

**What comes first and last in its reading order?**

The skill numbers nine files under the heading "Start Here". `macos.md` holds the first position, and `troubleshooting/common-issues.md` holds the ninth.

**What lies between those two files?**

Concepts come before the example, and the example comes before scenarios and references. Positions two and three go to `concepts/lifecycle-workflow.md` and `concepts/architecture.md`. The fourth is `examples/session-join-pattern.md`, and the fifth is `scenarios/high-level-scenarios.md`. Three files in the `references` directory fill positions six through eight: `macos-reference-map.md`, `environment-variables.md` and `versioning-and-compatibility.md`, in that order.